**What happens to requests when the gateway's database is down?**

*New to running the Claude apps gateway here. If Postgres goes away for a bit, do all my developers get locked out because their spend can't be checked?*

By default, no. The Claude apps gateway checks a developer's spend by querying Postgres with a two-second timeout, and it fails open. If the store is unreachable or the query times out, the request proceeds, the gateway logs warnings, and the response omits the `anthropic-ratelimit-unified-*` headers, which Claude Code uses for usage warnings and the cap percentage.

Fail-open helps only while your load balancer or orchestrator still routes traffic to the gateway. To have requests rejected during an outage instead, set `enforcement.fail_closed_on_error: true`.